**Q: If I leave `thinking` out of a Messages API request, I get no thinking. That's the default, isn't it?**

It's the default on Claude Opus 4.8, where thinking stays off until you request it. Claude Fable 5.2 does the opposite: a request without a `thinking` field runs with adaptive thinking, in which the model determines when and how much to think. You can't opt out either, because `thinking: {type: "disabled"}` returns a 400 error on Claude Fable 5.2.

Review each workload that omitted the field on Claude Opus 4.8, with three points in mind:

- Thinking tokens are billed as output tokens.
- `max_tokens` has to hold the thinking and the response text together, so revisit it.
- A lower `effort` gives you less thinking.